**Inventory sheet: what follows you to Claude Models on Google Cloud (Anthropic managed), and what stays behind**

First-time setup of this platform, the Anthropic-operated Claude API billed through Google Cloud Marketplace, creates a new Anthropic organization. A company that already has an organization ends up with two unconnected ones. Use this sheet to sort existing assets.

**Still valid**
- Knowledge of the Claude API. Request bodies, streaming, responses and model IDs such as `claude-sonnet-5-6` are the same, and the platform acts as the Claude API except where a platform-specific exception is documented. Vertex AI's feature limits are not among those exceptions, and `AnthropicVertex` is not the client to install.

**Does not carry over**
- Workspaces and Claude Console settings.
- A Zero Data Retention arrangement. One that covers the old organization does not extend to the new one.
- Access to a beta that is limited to selected organizations. The new organization needs that same access before code using the beta can rely on it.

**Remains in the old organization**
- Uploaded files
- Skills
- Batches
- Managed Agents resources

**Unavailable or built differently**
- MCP tunnels for Managed Agents are not available on this platform.
- Self-hosted workers for Managed Agents are written by your own team. The pre-built workers and the usual steps for environment keys do not apply, and `ant beta:worker` is not supported.

An application that refers to an uploaded file or a skill in the old organization therefore needs its own copy in the new one. An agent design built around MCP tunnels needs rethinking before the move is scheduled.